An engineer automates a circuit design program on a large display. Her application shrinks screen captures before sending them, and the tiny component values turn to blur. She is about to invent a crop-and-enlarge tool.

Claude's computer use toolset, `computer_toolset_20260801`, has that action as its `zoom` member. The input is `region: [x0, y0, x1, y1]`, the top-left and bottom-right corners of the area to inspect:

```json
{
  "type": "tool_use",
  "id": "toolu_01Kf7k2WpB4zQx6sC9dR3hTf",
  "name": "zoom",
  "toolset_name": "computer",
  "input": { "region": [100, 200, 400, 350] }
}
```

Her application runs the call. It captures only that region at full resolution and returns it as an image, scaled to fit within the usual screenshot dimensions with the aspect ratio preserved. Small text or dense UI that is illegible in a downscaled full screenshot becomes readable this way.